**Questions that developers ask before adopting Linked billing**

*What is the feature, and how mature is it?*
Linked billing lets an app choose, on each Claude API request, whether its own organization or a linked customer's Claude organization pays. It is part of Claude Platform OAuth, which is prerelease software. Endpoints, parameters and behavior can change during the beta, and it might not be suitable for production use.

*Is there a model on which it has left beta?*
No. Its status is beta on every model. On the Claude API, the Messages API offers it in beta for all models.

*Why does it have a header with a date in it?*
That is a beta header. The Claude API uses beta headers to open up experimental features and new model capabilities before they join the standard API. The one for Linked billing is `user-profiles-billing-2026-10-01`.

*Can a customer pay for a request in which Claude uses billable code execution?*
No. When a request bills a customer and also uses billable code execution features, the API refuses it with a 400. Send that request as one that your own organization pays for. The exception is an organization that Anthropic has limited to billing customers: it must bill every model request to a linked customer, so paying for the request itself isn't an option.

*Must `billing_policy` be stripped out before counting tokens?*
No. `billing_policy` is the request field that Linked billing uses, and `/v1/messages/count_tokens` tolerates it. The endpoint accepts the field as long as the request has the `user-profiles-billing-2026-10-01` header, and then ignores it. You can leave the field in place when you measure a request's size.